An engineer designing software to negotiate supplier deals worries that details from one negotiation will bleed into another, and she wonders how much a single agent should handle alone. Curative's design for signing medical providers addresses both points, as Anthropic described it on November 10, 2026.

Gwen, the health insurer's provider-contracting agent, carries a deal from initial outreach to signature and works both inbound and outbound leads. Each run of Gwen handles a single provider, mostly on Claude Opus, so nothing from other deals influences it.

Gwen also has support. Smaller agents around it review its rates, check its messages and answer its questions, and non-standard pricing escalates to humans. The engineer takes two ideas from this: one counterparty per run, with separate agents doing the checking.